An accountant whose small-business clients run their finances on Intuit keeps hearing the same question: the numbers moved, but why? She wants to know what Intuit says it is doing with AI on that front. In Anthropic's article "Building commerce agents with Claude," Intuit said that, working with partners like Anthropic, it is building highly personalized experiences that give customers a clear understanding of what's shifting in their business and why, so they can act with confidence. Intuit said it is creating "a financial system of intelligence" by combining frontier AI reasoning, including Claude, with its proprietary data, capabilities, intelligence and human expertise. The wording describes work in progress, and Claude is named as one part of the AI reasoning in that combination.